**A tool runner that halts at `max_tokens` or the server timeout**

Reaching `max_tokens` or running into the server timeout stops a Claude SDK tool runner on a request with Resumable Messages (beta), as long as automatic resuming isn't in use. This is expected behavior: the runner resumes a turn for you only when the SDK resumes automatically. Such a request is one that carries `resumption`, a parameter the SDK takes in its beta Messages methods.